**A teammate says our company already has self-hosted Claude Managed Agents, but I don't seem to have access. Should I file a new request?**

Check your organization first. Access to self-hosted Claude Managed Agents, the version in which you run the server yourself, is tied to a Claude Console organization. If you belong to one that already has access, sign in to the Claude Console at https://platform.claude.com and switch to that organization. If no organization of yours has access yet, the request goes through your Anthropic account team, so contact them.